**Q: I assumed `safeguards_storage` in the Workspace Policy event covered transcripts too. Why is there also a `transcripts_storage` field?**

They are separate rules. In the Compliance API feed (`GET /v1/compliance/activities`), an `org_workspace_policy_updated` activity uses `transcripts_storage` to report whether a Workspace that retains inference data must keep copies of its transcripts and cases in External Storage, and which storage it may use, after the update. `safeguards_storage` answers the same question for the Workspace's safeguards data.

The value of `transcripts_storage` is an `Optional`, `RequiredAny` or `RequiredSpecific` object, or null. Like the other Workspace Policy members, it is included only when the organization is enabled for it. Read each field on its own to learn the rule for that kind of data.